`ant auth login` signs you in and stores an access token that the Anthropic Ruby SDK can use for Claude API requests. The Ruby SDK does not renew that stored token. Once the token has expired, requests from the application fail with an authentication error, so renewal has to happen outside the SDK.